**Odd thing: I created a custom skill without giving it a title, yet it has a display name. Where did that come from, and can I choose my own at creation?**

It came from the `name` field in the skill's `SKILL.md` file. When you create a custom skill for Claude Managed Agents (beta) through the Skills API, the display name field is optional, and leaving it out makes the platform use that `name` value.

To set your own, pass the field explicitly. Its spelling depends on the SDK language:

- `display_name` by default, as in Python
- `displayName` in Java and PHP
- `DisplayName` in C# and Go

An explicit value can be up to 255 characters long. It doesn't have to be unique within your workspace, so several skills can share one.